An Azure role-based access control (RBAC) role on the Foundry resource is a prerequisite for calling Claude in Microsoft Foundry. **Foundry User** is one suitable role and **Cognitive Services User** is another. The role applies to the Foundry resource created during provisioning. It accompanies two other requirements, which are an active Azure subscription and access to the Foundry portal at https://ai.azure.com/.